An infrastructure architect is mapping where Claude's sessions run for each Slack channel at her company. One channel reports a value beginning with `env_`, another a value beginning with `ccpool_`, and she needs to know whether one of them is a mistake.

Both are valid. The `anthropic_beta_claude_tag_slack_channel` data source in the Anthropic Terraform provider (public beta) returns `settings.environment_id` for a Claude Tag channel as a string of either kind. A value starting with `env_` is the environment that Claude's sessions run in. A value starting with `ccpool_` is the identifier of a self-hosted runner pool.

```hcl
output "runs_in" {
  value = data.anthropic_beta_claude_tag_slack_channel.builds.settings.environment_id
}
```

For a data source block named `builds`, the prefix of this output tells her which case applies. The nearest settings level that sets `environment_id` decides its value.